**Standard campaign math in Claude's gift pyramid**

Standard campaign math is what Claude uses in the Claude app to fill in a gift pyramid (a fundraising campaign's donation tiers) from a goal number. Roughly a third of the goal comes from the top one or two gifts. The remainder tapers down through five or six tiers. At each level, Claude applies a prospect-to-gift ratio of 3-to-1 or 4-to-1, meaning three or four qualified prospects for every gift. These ratios are sector rules of thumb, and an organization's actual close rate may differ.